At a publishing house on Claude Enterprise, an Owner removes a model from the custom role used by the copyediting team. An Admin who sits with that team can still pick the model, and the Owner wonders whether the save failed.

It worked as designed. Role-level model access and effort limits affect only members whose role is set to "Custom." Members with the User, Admin, or Owner roles can use every model enabled at the organization level, up to the organization's effort cap for that model. An effort cap is the highest amount of computation per response that members can select.

To take the model away from the Admin too, the Owner would disable it at the organization level in Organization settings > Models. Disabling a model or capping its effort level there affects every member, including Primary Owners, Owners, Admins, and Users.